An extraction pipeline that always obliges the model to call a specific tool may start failing with 400 errors once it targets Claude Sonnet 5.6. In the Messages API, that model allows tool choice to be only `auto` or `none`. The two values that compel a call, `any` and `tool`, fall outside its request rules. This pattern is known as forced tool use, and the pipeline has to replace it with an alternative approach.